# Feature spec: a "Continue" button for Claude replies that hit `max_tokens`

**Problem.** In our writing assistant on the Claude Messages API, `max_tokens` sometimes ends a response while Claude is still inside a thinking block, the `content` block that carries its reasoning. Users need a way to resume.

**Required behavior.** The button stores the truncated response and follows it with a user message. In Python:

```python
messages.append({"role": "assistant", "content": response.content})
messages.append({"role": "user", "content": "Please continue."})
```

The API accepts a thinking block that `max_tokens` cut off when a `user` message comes after it. The second line is essential: a request that finishes on a thinking block is rejected with a 400 error.

**Rules for the implementation**

1. `response.content` goes in whole and unmodified, as a single assistant message. On a later user turn such as this one, sending thinking back is recommended, and the API decides by model which blocks to keep or strip, charging only for those it keeps. When the app returns tool results, sending every thinking block of the turn in progress is mandatory.
2. The thinking block must not be moved into the "Please continue" message as context. A thinking block inside a `user` message produces a 400 error.
3. Our caching step must skip thinking blocks, since `cache_control` on one also produces a 400 error.
4. Blocks with blank text must not be cleaned out as junk. The `thinking` field is only the readable part (a summary under `display: "summarized"`), and it may be an empty string under any `display` value. The full thinking sits encrypted in `signature`, and a block that has a signature is valid without text.